`apt install`, used with Anthropic's apt repository, installs Claude Desktop on Linux (beta) and automatically pulls in QEMU and the supporting packages that Claude Cowork's virtualization needs. Once the repository has been added, the command is:

```
sudo apt update && sudo apt install claude-desktop
```

Installing a downloaded .deb file directly is different: you have to add QEMU and its supporting packages yourself. They are needed only for Claude to run commands on your computer.